Giulia Kumar had signed in to her team's issue tracker through a Claude Code plugin's MCP server, one of the servers a plugin declares so that Claude gets its tools. When she stopped trusting the plugin and uninstalled it, she assumed that connection was cut as well.

Uninstalling a Claude Code plugin does not revoke the sign-in tokens for its MCP servers, and those tokens can remain on the computer. If the service she signed in to lists connected apps, Giulia should open that list and remove Claude Code there.

The marketplace, the catalog Claude Code fetched the plugin from, is a separate matter too. If her distrust extends to the marketplace's owner, she should remove the marketplace as well.